A team running a tutoring product plans to upgrade its self-hosted Claude Managed Agents server. The fallback plan is simple: if anything looks wrong, redeploy the older release against the same database.

Dynamic workflows can break that plan. This beta feature, on by default, lets an agent write a script that starts many agents, and the server executes it as a workflow run. Once the first run has happened, releases that predate dynamic workflows can't start on that database. A failed run counts too.

Rolling back to such a release then means restoring a backup taken before that run and losing every later change. To keep the simple fallback available, the team can prevent a first run by turning dynamic workflows off. That involves this setting in the settings file, followed by applying the change:

```yaml
workflows:
  enabled: false
```